**Signing users in to AWS without a client ID or device setup**

An IT team that wants users to reach Claude models on Amazon Bedrock through its own IAM Identity Center instance doesn't have to create an OpenID Connect client ID or hand one out. Claude Desktop on 3P registers that client itself, dynamically, while it runs. Nothing needs preparing on each machine either; pushing four keys through the managed configuration is the administrator's job. Those keys share the prefix `inferenceBedrockSso*`, and the approach they configure is called in-app AWS sign-in.